The design-system skill in Anthropic's Design plugin uses the word patterns for common UI solutions that combine components, and it names four kinds. Forms include input groups, validation and submission. Navigation includes the sidebar, tabs and breadcrumbs. Data display covers tables, cards and lists, and feedback covers toasts, modals and inline messages.